# Planning note: a security firm's path through the Cyber Verification Program

This note plans how a penetration testing firm joins Anthropic's Cyber Verification Program (CVP) and later uses Claude for client work.

**Verification.** The firm verifies as a business, the type for companies, nonprofits, universities, government teams, and other organizations. It wants Red Team Access, the tier for authorized offensive work. Red Team Access and Specialized Access must be applied for from a Claude Console or Claude Enterprise organization, so the firm applies from its Claude Console organization.

**Evidence from the firm's site.** An applicant's own website counts for some items only. The page describing the firm's testing services is an example that works, as is a public trust center page listing a certificate.

**Client engagements.** Tier approval covers internal use. Staff using Claude on client work is a *managed service*, provided the client gets only finished, staff-reviewed deliverables and never prompts the model or sees raw output. Applications are open. The firm prepares an account of how the service runs, who operates the model, and what customers receive, plus a security contact and the signing officer's name and title.

**A later defensive product.** A *constrained product* (Defense Access, data retention required, customers unable to direct the model or see raw output) would need a description of what it does, who uses it, and how customers interact with it. Product links, a security contact, and the signing officer's name and title are also needed, while supporting materials are optional.

**Constraint.** No customer is served before explicit approval, because doing so violates the CVP terms and is grounds for removal.